**Summarizing a lecture from hundreds of frames**

Wei's note-taking tool captures a still whenever a lecture slide changes, giving roughly 400 frames per class. He currently sends them one request at a time and loses the thread between slides.

The Claude API analyzes several images jointly in a single request. It accepts JPEG, PNG, GIF, and WebP; animations are unsupported, and only the first frame is used. The ceiling is 600 images per API request, or 100 on models with a 200k-token context window, while claude.ai allows 20 per turn.

Beyond 20 images, a stricter dimension limit covers every image in the request, and oversized ones are rejected with an `invalid_request_error`. Keeping both sides at or below 3,000 px stays under it on all platforms. The request size limit, 128 MB on the first-party Claude API, can be reached before the image count, so Wei downsamples the frames and references them by Files API `file_id`.